**Q: I typed "Summarize our Q3 results" and Claude just replied in chat. How do I get something shareable, and better results generally?**

Ask for the deliverable. "Turn our Q3 results into a one-page doc for the leadership team" gets an artifact, a standalone output you can share and keep working on (docs need a paid plan). Three more habits help:

- **Be specific.** Instead of "Build a budget tracker," mention expenses by category, a pie chart breakdown and an over-budget warning.
- **Describe the end user.** A flowchart for new employees comes out differently from one for the engineering team.
- **Build on earlier work.** Ask at the end of a conversation, when Claude already understands the problem.